**Claude's ClinicalTrials.gov connector: eligibility criteria from prior studies**

The ClinicalTrials.gov connector helps Claude users design eligibility criteria, the inclusion and exclusion rules for a trial, by showing what prior studies typically used. Requests can go down to specific lab-value cutoffs, as in this sample prompt:

"What eligibility criteria do Phase 2 NASH trials typically use? Show me HbA1c cutoffs"

Two of the connector's tools work with eligibility data. `get_trial_details` returns the full inclusion and exclusion criteria for a trial identified by its NCT number, and `search_by_eligibility` supports keyword searches in criteria text, such as "HbA1c > 8%".